Several-fold is the size of the cost reduction Anthropic has published for Claude agent loops that reach high cache hit rates. A developer whose own calculation of prompt-caching savings lands well beyond that scale has a reason to recheck the arithmetic and the assumed prefix. The reference used for this check is the published agent-loop range, and its exact figures should be taken from the current Cost Optimization page.